Sometimes a React Native app using the Zoom Meeting SDK shows its interface yet fails to get into the meeting. The things to inspect are the role, the ZAK (used for host start flows) and the password field, along with whether the meeting data is valid. The partner-built Zoom plugin for Claude states this in its Meeting SDK React Native decision tree as "UI loads but cannot join -> wrong role/ZAK/password field or invalid meeting data."